**One Claude Code install folder isn't writable. Can I just chown that one?**

*The install error names a path inside `~/.local/share/claude`.*

Fix the whole set. On macOS and Linux, when one Claude Code install directory isn't writable, or the error names a path inside one, take ownership of all of them:

```bash
sudo mkdir -p ~/.claude/downloads ~/.local/bin ~/.local/share/claude ~/.local/state/claude ~/.cache/claude
sudo chown -h $(whoami) ~/.claude ~/.local ~/.local/bin ~/.local/share ~/.local/state ~/.cache
sudo chown -R $(whoami) ~/.claude/downloads ~/.local/share/claude ~/.local/state/claude ~/.cache/claude
```

The `mkdir` line creates whatever is missing. The `chown -h` line covers `~/.local/bin` and the parent directories, while the `chown -R` line covers the install directories together with their contents. After all three commands finish, run the Claude Code install command again.